**Is there a separate upload procedure to learn for self-hosting?**

No new procedure exists. A developer who has sent images or documents to the hosted service follows the same steps to upload them to a self-hosted Claude Managed Agents server, once the server has a file store and its preview Files API is on. One item is added to the request, and only when the target is the self-hosted server, because the hosted service refuses it: the beta `self-hosted-files-2026-12-09`.